**I'm building a lookup table for the `product` column in Claude organization analytics. What's the full list of values, and where does an `office_agent` row keep its detail?**

There are five values, and they are the canonical Cost & Usage product names: `chat`, `claude_code`, `cowork`, `office_agent` and `chat_cowork_unified`. The last one stands for Chat and Cowork unified, meaning Cowork's features inside claude.ai chat. For an `office_agent` row, the per-surface breakdown is in that row's `office_metrics`.

Not every Claude API analytics endpoint returns all five. Get Plugin Usage (`/v1/organizations/analytics/plugins`), for instance, only yields `cowork`, `claude_code` and `chat_cowork_unified`.